MyBills AI has a search that, according to its Claude marketplace listing, works across 300+ billers all over India. A biller is a company that issues a bill, and the plugin handles electricity, water, piped gas, mobile postpaid and broadband bills. Users type a bill type or a company name, or attach a photo or PDF of the bill, and then pick their company from a numbered list.